**Our deploy pipeline creates agents and edits them, and sometimes checks their version history. What does its role need on Claude Platform on AWS?**

Three IAM actions under the `aws-external-anthropic` prefix cover that workflow. `CreateAgent` authorizes `POST /v1/agents`, and `UpdateAgent` authorizes edits through `POST /v1/agents/{id}`. Version history comes with `GetAgent`, which covers `GET /v1/agents/{id}/versions` along with `GET /v1/agents/{id}`.

Two agent actions remain, and the pipeline needs them only if its job grows. `ListAgents` authorizes `GET /v1/agents`, and `ArchiveAgent` authorizes `POST /v1/agents/{id}/archive`.